A platform engineer keeps some of her team's slash commands in a separately named folder and her hook configuration under `config/`. She asks whether a Claude Code plugin can load from those places, and whether the usual folders then stop loading. The plugin-structure skill in Anthropic's claude-plugins-official repository shows that the `plugin.json` manifest accepts custom component paths in the fields `commands`, `agents`, `hooks` and `mcpServers`:

```json
{
  "name": "plugin-name",
  "commands": "./custom-commands",
  "hooks": "./config/hooks.json",
  "mcpServers": "./.mcp.json"
}
```

The skill marks one point as important: custom paths supplement the defaults and do not replace them. Components in both the default directories and the custom paths will load. If she keeps files in `commands/` as well as in `./custom-commands`, both sets of commands load.